**Test plan: a refusal detector for Claude Managed Agents (Python, pytest)**

The function under test takes the `stop_reason` and `stop_details` values from a `session.status_idle` event, the event through which Claude Managed Agents reports a refused turn. It must return `True` when the `type` of either value is `refusal`.

```python
import pytest

def is_refusal(stop_reason, stop_details):
    return any(
        (field or {}).get("type") == "refusal"
        for field in (stop_reason, stop_details)
    )

REFUSAL = {"type": "refusal"}
OTHER = {"type": "placeholder"}  # stand-in, not an API value

@pytest.mark.parametrize("reason, details, expected", [
    (REFUSAL, REFUSAL, True),
    (REFUSAL, None, True),
    (OTHER, REFUSAL, True),
    (OTHER, None, False),
])
def test_is_refusal(reason, details, expected):
    assert is_refusal(reason, details) is expected
```

**Why these four cases**

1. Both fields agree, which is the simplest refusal.
2. Only `stop_reason.type` signals it. A `null` `stop_details` (`None` in Python) doesn't clear the turn.
3. Only `stop_details.type` signals it.
4. Neither does. Every turn that wasn't refused has `stop_details` set to `null`, so this fixture uses `None`. A fixture of a non-refused turn with populated details would be unrealistic.

**Fixture shape.** Build `stop_reason` with a `type` key. The bare form `stop_reason: "refusal"` belongs to the Messages API, which returns a refusal as a 200 response. Fixtures copied from Messages API tests would exercise the wrong shape.

**A further test for agents with async tools.** When async tools are in use, later idle events can repeat a refusal that was already reported. `is_refusal` returns `True` for each of them, which is correct for one event at a time. The code that sends alerts or increments a refusal metric needs its own test: feed it the repeated events and confirm that it doesn't treat each one as a new refusal.